`option.WithRequestTimeout()`, passed directly to the Anthropic Go SDK client or to a single request, suppresses the error `streaming is required for operations that may take longer than 10 minutes` as long as its value isn't zero. A context timeout has no such effect. Pick a duration long enough for the response, and remember that an idle connection can still drop. The default HTTP client waits at most 10 minutes for response headers, so a longer wait also needs your own client through `option.WithHTTPClient()`:

```go
client := anthropic.NewClient(
	option.WithRequestTimeout(30*time.Minute),
	option.WithHTTPClient(&http.Client{}),
)
```